Consider a Claude API application that passes product photos by URL, references documents through the Files API, loads Agent Skills, and uses the MCP connector. Its requests keep the same Messages API shape on AWS-managed infrastructure, but all four of those dependencies have to go. Neither input source is supported, and neither agent infrastructure feature is supported, on the `bedrock-mantle` endpoint of Claude in Amazon Bedrock.